The new action names in self-hosted Claude Managed Agents 0.20.0 have to be added to the rules and grants of your own authorization service (policy engine) before the servers are upgraded. The table of names is in the documentation inside the new archive, where a search for `authorizer@v1` finds it. Adding doesn't mean replacing: the old release still uses the old names, so they stay for as long as you might roll back. Also review each rule that matches actions by a pattern. One that allows every `list` action, for example, lets people read each other's memories in 0.20.0.